The regional pricing premium for Claude on Amazon Bedrock (`bedrock-runtime`) is 10 percent, measured against the price of a global endpoint. It is charged on regional (CRIS) endpoints, the type that routes traffic through specific geographic regions, and it has two conditions: the model is Claude 4.5 or later, and the usage is outside AWS GovCloud. Global endpoints, which route dynamically to regions with available capacity, carry no pricing premium at all.